Players of a board-game rules helper mostly ask quick things, such as how many cards to deal. Once in a session, someone describes three special powers colliding on the same turn, and that question needs real care. The developer is happy with the app's overall setting and doesn't want to retune everything for a rare case.

Claude's thinking, the reasoning it does before it answers, can be steered from the prompt for a single turn. When the app spots a tangled rules dispute, it words that turn's prompt to ask for careful working. The same approach applies in the other direction, for one routine turn that needs little thought.

Effort remains the general control on Claude Platform for how readily and how deeply Claude thinks. Steering from the prompt is the option meant for one hard or routine turn.